**Q: I always upgrade with `--reuse-values`. Any catch for the egress gateway when taking self-hosted Claude Managed Agents on Kubernetes past 0.17.0?**

There's a memory limit to set. When you upgrade from 0.17.0 or earlier and run the egress gateway, set `egress.gateway.resources.limits.memory` to `1Gi` in either of two cases: you pass `--reuse-values`, as you do, or your sandbox values file specifies a smaller limit.

```yaml
egress:
  gateway:
    resources:
      limits:
        memory: 1Gi
```

Below `1Gi`, the egress gateway can exhaust its memory, which cuts off your sandboxes.